If a Claude Enterprise organization finds that it can no longer create a new analysis of its team's Claude usage because the monthly allowance is used up, it has reached the smart reports limit. There are two ways forward. One is to wait for the first day of the following calendar month, the reset date that the smart reports page shows. The other, when more reports are needed earlier, is to get in touch with the account team.